The Padlet connector for Claude exposes named tools for working with padlets, Padlet's collaborative boards. Its Claude marketplace listing includes `create_padlet`, `create_posts`, `create_post_connection`, and `create_padlet_arcade_activity`. It also shows `add_comment_to_post` and `get_current_user_info`, along with the deletion tools `delete_comment`, `delete_automations`, and `delete_custom_fields`.